Respond automatically is the Claude Tag setting that turns on proactive replies in a channel. In an on-call channel it works together with the alert integration, which includes @Claude in each alert it posts. With both in place, Claude picks up every paging alert that tags it and replies in the alert's thread with its investigation. No person on the team has to tag Claude for the investigation to begin.